**`maxConcurrentCalls` (Anthropic TypeScript SDK, self-hosted environments)**

`maxConcurrentCalls` controls how many tool calls may run at once when the Anthropic TypeScript SDK's beta helpers serve managed-agents sessions from a self-hosted environment. By default, calls run one at a time. A higher value runs the calls of different session threads concurrently, and `null` removes the limit. With either a higher number or `null`, your tools must be safe to call concurrently.